**`type: "http"` MCP server in the TypeScript Agent SDK**

In the TypeScript Claude Agent SDK (`@anthropic-ai/claude-agent-sdk`), an `mcpServers` entry with `type: "http"` and a `url` connects the agent to a Model Context Protocol (MCP) server over HTTP. This example connects to the Claude Code documentation server, permits all of its tools with a wildcard in `allowedTools`, and prints the successful result.

```typescript
import { query } from "@anthropic-ai/claude-agent-sdk";

for await (const message of query({
  prompt: "Use the docs MCP server to explain what hooks are in Claude Code",
  options: {
    mcpServers: {
      "claude-code-docs": {
        type: "http",
        url: "https://code.claude.com/docs/mcp"
      }
    },
    allowedTools: ["mcp__claude-code-docs__*"]
  }
})) {
  if (message.type === "result" && message.subtype === "success") {
    console.log(message.result);
  }
}
```